The single word "pipeline" can mean two different things to a business owner: a quick overview of deal stages plus total value, or a prioritized list of people to call. A clarifying question comes before any work, so Claude is directed to ask which of the two the owner wants and route from the reply. Scoring leads on a bare "pipeline" is ruled out. The instruction is the second workflow step of the lead-triage skill, which belongs to Anthropic's small-business plugin.